**Symmetric sensitivity axes in lbo-model**

In Anthropic's lbo-model skill (model-builder agent plugin, anthropics/financial-services GitHub repository), the row and column axes of a sensitivity table are built symmetrically around the leveraged buyout model's actual assumptions. Its example uses a base entry multiple of 10.0x:

```
[8.0x, 9.0x, 10.0x, 11.0x, 12.0x]
```

The center cell is then the base case. Its IRR (internal rate of return) or MOIC (total proceeds divided by total investment) must equal the model's actual IRR or MOIC output, which the skill calls the proof that the table is wired correctly.